**Zero data retention and a Workspace's safeguards storage in PHP**

For zero data retention, a Workspace has a matching option in its safeguards storage setting. PHP developers got that option on 2026-12-18, with version 1.23.0 of the Anthropic PHP SDK. The setting on the Workspace is named `safeguards_storage`, and the value that the release added to it is `none`.